The lab-assistant agent at a coffee roastery needs the standard agent toolset without web access, several in-house tools kept as JSON, and every skill the team writes. Its developer assumes she must choose between inline tools and file-based ones.

With `ant apply`, the `ant` CLI command that builds Claude API resources from files, one `tools` list holds both:

```markdown
---
name: Roast assistant
model: claude-opus-5-6
tools:
  - type: agent_toolset_20260401
    configs:
      - name: web_search
        enabled: false
      - name: web_fetch
        enabled: false
  - ./tools/*.json
skills:
  - ../skills/*
---

You help roasters review batch logs.
```

Saved as `agents/roast.md`, the file keeps the toolset inline, and the tools in `agents/tools/*.json` are inserted where the glob sits. The `../skills/*` glob references every skill under `skills/` and skips other matches such as a README. A path or glob that matches nothing is an error, so each one needs at least one match before she applies.